`model-builder` is a component of the Model Builder plugin for Claude. Given a ticker and an assumption set, it builds DCF (discounted cash flow), LBO (leveraged buyout), three-statement and trading-comps (trading comparables) models live in Excel. It is meant for cases where a clean model is needed from scratch, and the plugin's listing says it is not for updating an existing coverage model.